# Timeline: one afternoon with **Allow images and PDFs by URL** switched off and on

This illustrative timeline follows an organization on Claude Platform on AWS. The setting also exists on the Claude API and Claude Models on Google Cloud (Anthropic managed), and on no other platform.

**13:00.** A user sends a Claude Managed Agents session a PDF brochure with a `url` source. The setting is on by default, so the agent has the file.

**13:30.** An organization admin opens the **Capabilities** page of the Claude Console (platform.claude.com/settings/capabilities) and turns the setting off. A change can take up to an hour to apply, so the team allows until 14:30.

**14:30.** The agent keeps running, but without the brochure. With the setting off, a session drops any `url`-sourced image or PDF, even one that arrived before the change.

**14:45.** A message batch is processed. Each request in it that references an image or PDF by `url` comes back with an `errored` result. Files supplied as base64 data or by Files API `file_id` are not blocked.

**15:00.** A developer asks whether the admin also disabled web search, web fetch or the MCP connector. The admin did not. Those three have separate settings on the same **Capabilities** page, and none was touched.

**15:15.** The admin turns the URL setting back on, and the same delay of up to an hour applies.

**16:15.** The agent still lacks the brochure. Re-enabling the setting does not return a dropped file, so the user sends the PDF again in a new message.